Of ninety newsrooms using a headline-testing tool, sixty passed the screening rules that Anthropic signed off on in writing. The analyst saved only a pass or fail flag and planned to drop the thirty that failed.

Both shortcuts need fixing. A platform on Claude Platform whose zero data retention (ZDR) eligibility criteria Anthropic approved in writing applies them to each end customer and records three things: the criteria, the date and the result. When the company marks the newsrooms that meet the criteria, it sets the type to `policy`, and each marked newsroom needs a user profile. The thirty others get a second check against Anthropic's eligibility list, since a newsroom on the list is eligible too. Either way, the newsroom must have a direct agreement with the company, and nobody else can start being served with ZDR.